**Scheduled tasks in Claude Code on the web, version 2.1.359**

Scheduled tasks in Claude Code on the web were improved in two ways by Claude Code 2.1.359 (January 5, 2027). Notifications were extended, so a user can also be told when a setting keeps their task from running, for example an admin turning off scheduled tasks. And when Claude creates a scheduled task in a session and it is saved without the connectors Claude wanted for it, a card often offers to add them.